**Q: I'm stuck. In my Windows Zoom Video SDK app I grab the user who's sharing, get their share canvas and subscribe, but the window shows nothing. What am I missing?**

You have probably hit the common mistake named in the Windows Video SDK guide of the Zoom plugin, a partner-built Claude plugin in Anthropic's knowledge-work-plugins repository. The wrong pattern looks like this:

```cpp
// WRONG - This won't work for remote screen shares!
IZoomVideoSDKUser* sharingUser = ...;
IZoomVideoSDKCanvas* shareCanvas = sharingUser->GetShareCanvas();
shareCanvas->subscribeWithView(hwnd, aspect);  // May fail or show nothing!
```

According to the guide, calling `GetShareCanvas()` on the `IZoomVideoSDKUser` object doesn't give access to the active share stream, so for a remote share the subscription may fail or show nothing. You must use the `IZoomVideoSDKShareAction*` provided in the `onUserShareStatusChanged` callback, and get the canvas from it with `pShareAction->getShareCanvas()`.